Ben, a legislative researcher, keeps one Claude Desktop conversation open all week for every question about a single bill. By Thursday, replies take noticeably longer to begin, and his allowance is shrinking faster than it did on Monday, even though his messages are just as short.

The length of the conversation explains both. On Claude for Government, each message Ben sends carries the entire conversation with it until Claude compacts. Compacting is the app's term for summarizing the earlier part to make room and carrying on from that summary. Before that point, a longer conversation draws more from his allowance, and responses can be slower to start.

Window size matters here: on a model with a 1M context window (about one million tokens), compacting arrives later than with a window of about 200K.